**Timeline: How YMCA South Australia Rolled Out Claude**

YMCA South Australia, a nonprofit with more than 65 locations, phased its implementation of Claude deliberately. The Claude case study on the organization gives the order of the stages without dates.

**Stage 1: Personal adoption.** One team member began using Claude personally. The value became clear quickly and the use cases expanded. This stage served to prove value.

**Stage 2: Organizational rollout.** Moving to Claude for Nonprofits represented a commitment to one tool across the organization. Consolidation reduced overhead for security, compliance and billing, and it created a cohort of users learning together. The rollout came with SSO (single sign-on) enforcement and domain capture.

**Stage 3: Ongoing infrastructure work.** This stage covers custom skills, MCP (Model Context Protocol) integrations and an AI Acceptable Use Policy. YMCA South Australia built more than 20 custom skills, which encode its organizational knowledge, brand standards and operational procedures. That knowledge became documented, consistent and accessible instead of depending on individual staff members, so the skills provide continuity when someone goes on leave or changes roles.

**Emerging use: Structured site autonomy.** The case study describes this as a use case still emerging. Custom skills allow center managers to flesh out new program concepts on their own. A manager can review financials, check organizational alignment and develop a rough idea into a well-structured proposal, with no corporate services involvement at the ideation stage.